A game artist who works with both engineering models and mesh files wonders what does the work when an AI agent changes a 3D file's format on his Windows PC. He wants the name of the actual program so that he can recognize it.

In the 3D CAD Converter plugin from the Claude marketplace, the relevant component is contenta-cad. Its description begins: "Convert 3D CAD and mesh files with the 3D CAD Converter CLI (cadconvert)." CLI stands for command-line interface, and the tool's name is:

```
cadconvert
```

That gives him two names with separate roles. The name contenta-cad belongs to the plugin component, while `cadconvert` is the command-line tool that contenta-cad uses for converting. The description covers both kinds of file he handles, 3D CAD files and mesh files, and the plugin runs locally on them.